When many end customers share one organization's access to the Claude API, it helps if a restriction or ban can fall on one customer and not on the whole organization. That is possible when Anthropic can separate each customer's requests from everyone else's, including the organization's own usage. The Claude Platform feature that provides this separation is the user profile. A business can set one up and use it without handing Anthropic details that identify the end customer.